**Q: I launched Claude Code with `--plugin-dir`, but `claude plugin list` says the marketplace version is enabled. Which copy is really running?**

In a terminal session, an enabled `--plugin-dir`, `--plugin-url`, or `CLAUDE_CODE_PLUGIN_DIRS` plugin replaces an installed marketplace plugin with the same manifest name, and it does so silently. The exception is when managed settings `enabledPlugins` lock that plugin's id. `claude plugin list` keeps showing the marketplace row as enabled because the row reflects your settings rather than what loaded. To confirm the override, start with `--debug` and read the log under `~/.claude/debug/`, the only place that records it:

```
Plugin "<name>" from --plugin-dir overrides installed version
```